# Annotated commands: the Docker Compose connect token switch for a Claude Enterprise MCP tunnel

Three commands move a Docker Compose host to a new connect token, the credential that its tunnel client reads. Run them in a single shell from the install's deployment directory, since the third depends on variables from the second.

## Writing the file

```bash
(
  sudo -v && printf 'Connect token: ' && read -rs TOKEN; echo
  [ -n "$TOKEN" ] && printf %s "$TOKEN" |
    sudo install -m 0400 -o 65532 -g 65532 /dev/stdin data/connect-token &&
    sudo ls -l data/connect-token
)
```

The destination, `data/connect-token`, is where the old token sits, and it gets overwritten. Save the old token in your secrets manager first and leave it there until it's revoked. A good result lists the file with the current time and a nonzero size.

## Adding a client

```bash
OLD=$(docker compose ps -aq tunnel-client)
docker compose up -d --no-deps --no-recreate --scale tunnel-client=2 tunnel-client
NEW=$(docker compose ps -aq tunnel-client | grep -v "$OLD")
```

`OLD` is captured before scaling and `NEW` afterward. The added container reads the new token. Two clients run for a short time, so the tunnel has to be under its tunnel client limit.

## Retiring the first client

```bash
sleep 5; docker logs "${NEW:?}" 2>&1 | grep "at capacity" ||
  { docker logs "$NEW" 2>&1 | grep "relay authenticated" && docker stop "$OLD" && docker rm "$OLD"; }
```

A match on `at capacity` skips the braces entirely. Inside them, `docker stop` and `docker rm` run only after `relay authenticated` is found. Empty output earns one retry. After a second empty result, or after `at capacity`, remove the second tunnel client.